Event deltas, which preview text while the model is still generating it, were extended to session thread streams in Claude Managed Agents on July 22, 2026. This endpoint began accepting the `event_deltas[]` query parameter already used on the session-level stream:

```
GET /v1/sessions/{session_id}/threads/{thread_id}/stream
```

With it, a client can show a subagent's text as it is produced. The preview has a limit: each connection covers the one thread it is reading and no others.